# Server-pushed state change notifications in MCP

Defining how Model Context Protocol (MCP) servers push state change notifications is assigned to the same working group that carries on the development of Tasks. Clare Liguori, Peter Alexander, Luca Chang, and Caitie McCaffrey are its leads, and a Discord channel for it is not listed yet. That group is Tasks and Events.